No cache write is billed for a Claude API request whose 1-hour breakpoint at token 4,000 misses while its final 5-minute breakpoint at token 7,000 hits. All 7,000 tokens are cache reads. The last hit is the final `cache_control` block itself, and no 1-hour block follows it, so the three positions used in mixed-TTL prompt cache billing (`A`, the last hit; `B`, the last 1-hour block after it; `C`, the last block) are equal. Any time `B` or `C` lies past `A`, that position must be a miss.